A saved file that doesn't turn up when you search by name may be stored under a different name in the standalone Claude Science app's **orgs** folder. Renaming a file in the app may not have changed it on disk, and accented or non-English letters are dropped from stored names. Searching for an extension such as `*.csv` instead of a word like `*figure*` can locate it. Expect one file per version, for example `v1a2b3c4d_Figure2.png`. Work from copies and leave the originals unmoved, unrenamed, and unedited, which keeps them ready to add to Claude.